**Integrity checks in the data-consolidate skill**

Anthropic's Claude for Manufacturing plugin includes a skill, data-consolidate, that joins a plant's systems and exports into one consolidated dataset made of tabs such as `sales_orders` and `downtime_events`. Once the join is done, the skill runs integrity checks in code against every row. Each failure is written as a named value into the row's `integrity_flags`, and a single row may collect several. A flag is not one of the skill's mismatch classes, and it is never repaired silently: every flag is counted in the figures block and reported with example rows.

Eight flags exist: `sign_convention`, `mixed_sign`, `end_before_start`, `duration_mismatch`, `ncr_part_differs`, `ncr_dated_before_wo`, `future_timestamp` and `units_conflict`.

Two of them concern machine stoppages on `downtime_events`. When `ended_at` falls earlier than `started_at`, the row gets `end_before_start`. Its stated duration loses trust, so its minutes stay out of every minutes total and out of the minutes ranking. The stoppage itself still counts as an event, and the exclusion is stated with the row. When the stated duration and end minus start differ by more than a minute, the flag is `duration_mismatch`. Both figures are shown, and the minutes are held out in the same way until the plant says which is right.

Two others apply to any tab. `future_timestamp` catches a created, last-modified or transaction date later than the run time, and it makes the `as_of` of that source system untrusted. Due, promised and delivery dates are left out of this test. `units_conflict` marks two units appearing for one key, after which nothing is totalled across them and nothing is converted.